**How can I let users see what Claude Sonnet 5.5 is doing between tool calls? I'm using adaptive thinking.**

Three steps on the Claude API surface a summary of each note the model writes between tool calls:

1. Set the `display` field of the thinking configuration to `"updates"`. The field is spelled `display_` in the Ruby SDK and `Display` in the C# and Go SDKs.
2. Opt in to the beta by sending this header:

```text
anthropic-beta: thinking-display-updates-2026-08-18
```

3. In your client, render every `thinking` block that has text in it.

Claude Sonnet 5.5 returns notes longer than a sentence or two as progress-update `thinking` blocks, and their text is empty at the default display setting. These steps apply to adaptive thinking only. Under the `between_tools` thinking type, sending `display` returns a 400 error.